# Annotated example: reading findings in a marketplace validation report

An administrator at a Claude Enterprise organization calls the Plugins API's `validate_repository` endpoint and receives these fields:

```json
{
  "valid": false,
  "total_plugin_count": 3,
  "manifest_error": null,
  "manifest_error_code": null,
  "plugin_errors": [
    {
      "name": "deploy-helper",
      "error": "The plugin has a top-level bin/ directory.",
      "error_code": "marketplace_sync_bin_directory_not_allowed"
    }
  ]
}
```

**`manifest_error_code` is `null`.** This field holds a code only when nothing could be validated, so here the content was read.

**`deploy-helper` would be skipped.** Its `error_code` is stable and suits program logic. Had the plugin shown more than one problem, `error_code` would report only the first, and `error` would join every message. A dashboard that displays the code alone can hide the rest.

**Suppose another plugin carried the warning `marketplace_sync_plugin_not_scannable`.** Warnings have their own `error_code`. This one is an estimate that the files are too repetitive for the content scan. It shows up whether or not the organization scans plugins, and a scan may end `errored` even when it never appeared. With content scanning on, files that the scan cannot check have real effects at synchronization. An update to an existing plugin is skipped if the problem is found, leaving the served version unchanged. A plugin new to the marketplace is stored, but the `errored` scan keeps it from members.

**Suppose a code is unfamiliar.** The set can grow, so location supplies the meaning:

- `manifest_error_code`: validation of the content was not possible.
- `plugin_errors` entry: a synchronization would skip the plugin.
- Warning: validation found no grounds for skipping it.